"Nothing is waiting, yet my floor plan never rendered," writes a customer of an interior-design app. The backlog graph shows zero, so the developer suspects that a machine grabbed the job and froze before starting.

Self-hosted Claude Managed Agents environments (beta, header `managed-agents-2026-04-01`) report exactly this state. In the response of `GET /v1/environments/{environment_id}/work/stats`, the field `pending` (`Pending` in C# and Go) counts items that a worker has claimed but not yet acknowledged. The worker helpers acknowledge each item before processing it, so `pending` stays near zero in normal operation, even while sessions are running.

The alert should therefore fire on a sustained non-zero value, which points to a worker that stalled between claiming and acknowledging. In Python, run from monitoring tooling outside the worker host:

```python
import os

import anthropic

client = anthropic.Anthropic()

stats = client.beta.environments.work.stats(os.environ["ANTHROPIC_ENVIRONMENT_ID"])
print(stats.pending)
```